# Decision Guide: Where Claude Should Search and Where the Weekly Plan Should Go

Two choices shape a weekly plan made in the Claude app: the scope of the search and the destination of the result.

## Choosing the search scope

**Individually connected tools suit a plan built on your own calendar and mail.** When you connect tools such as calendar and email one by one, Claude searches what your account can access in those tools.

**The "Ask [Your Company Name]" project suits organization-wide questions.** This is a separate project that appears in your sidebar, set up by an admin and connected to company-wide sources. Working there, Claude searches in one place across team documents in SharePoint, company-wide Slack channels, other people's shared files and company knowledge bases.

Using that project does not normally widen your permissions, because results follow what you are allowed to see in each tool. One exception applies: if a custom connector was set up with a shared credential, such as an API key, everyone sees whatever that credential can access.

## Choosing the destination

| You want | Ask Claude for |
|---|---|
| A file for reference | A Word document |
| Rows and columns | A spreadsheet |
| The plan in Notion | An addition to your Notion workspace |
| The plan in Slack | A Slack message to yourself |

A file is convenient to consult. To have the plan live in a tool you use daily, such as Notion or Slack, enable that tool's connector and tell Claude to put the output there instead.